Billing for Claude Platform on AWS runs through AWS Marketplace. Usage is billed in Claude Consumption Units rather than prepaid credits, which is a change for teams coming from an existing Anthropic organization. Spend limits are handled elsewhere: you set them in the Claude Console, even though the charges come through AWS Marketplace.